**Q: I assumed receivables aging in the Business Pulse report runs 30/60/90, with red only once an invoice passes 90 days. Correct?**

No. The business-pulse output template in Anthropic's Small Business plugin sorts accounts receivable aging, which groups unpaid invoices by age, into three buckets, and none of them starts at 90 days:

- 0–30 days: the amount alone, with no flag
- 31–60 days: flagged yellow if the amount is nonzero
- 61+ days: flagged red if the amount is nonzero

Red therefore appears as soon as any amount falls in the 61+ bucket. The breakdown sits under "AR aging" in the Cash & Finance part of the report.